**A range that begins before 2026-07-01**

Asking for connector authentication counts from 2026-06-15 to 2026-07-15 yields null for all managed-auth fields, not a figure for the July days alone. Starting on 2026-07-01 or later yields exact counts of distinct users with one or more qualifying days, and the window replaces the day in the rules for null versus 0 and for mint events (provisionings of a managed credential). This is how date-range rollup mode (`starting_date`/`ending_date`) handles `managed_auth_distinct_user_count` and `individual_auth_distinct_user_count` in Get Connector Usage, the Claude API endpoint for Claude Enterprise organizations with a `read:analytics` key.

```
GET /v1/organizations/analytics/connectors?starting_date=2026-07-01&ending_date=2026-07-15
```